**Q: "Only people invited" on a Claude project: who sees what?**

By default, just you. "Only people invited" is the setting that makes a classic Claude project private on a Team or Enterprise plan, and its creator starts out as the only user with access.

Everything in the project stays out of reach of other members of your organization unless you explicitly invite them. That covers the chats, the project knowledge, and the artifacts. Inviting someone gives them the project and its knowledge base, while your chats remain private unless you choose to share them. The new version of projects (beta) works differently: those projects can't be shared with anyone.